**A contractor pasted a Claude API key into a public repo last month. Is there a network-level safeguard so that a mistake like that hurts less next time?**

IP allowlisting is built for that situation. You name the IP ranges that you trust, and covered requests to your Claude organization are accepted only from those ranges. Someone who finds a leaked key then has a much harder time using it, which can prevent data leaks and lowers the likelihood that you're charged for abusive use.

The feature is in beta. It is offered under your agreement with Anthropic, such as the Commercial Terms of Service and the Service Specific Terms, and its settings and behavior can change while the beta lasts.